After switching off skill creation, sharing and publishing in Claude, an administrator named Olu is surprised that the whole company can still reach Salesforce through Claude. He assumed the stricter settings would narrow that too, and he wants only the sales team to have it.

An organization's skill and plugin governance posture does not currently control connector access. Connectors, which give Claude access to tools like Salesforce, Slack or Google Drive, are managed separately. They are turned on or off for the whole organization. On Enterprise plans, they can also be scoped per group through custom roles.

If Olu's company is on an Enterprise plan, he uses custom roles to scope the Salesforce connector to the sales group. Otherwise, the control he has is the org-wide on/off switch, and changing the posture settings will not alter it.